**How a model judge grades a RAG system end to end**

Retrieval augmented generation (RAG) lets Claude answer domain-specific questions from a knowledge base such as internal documents. The Claude Cookbook guide "Retrieval augmented generation", published July 2, 2024, measures such a system end to end by using a second model as a judge. The test covers 100 questions. For each one, the judge receives the RAG system's output, called the Generated Answer, and a reference, called the Correct Answer. It returns its reasoning and a true or false verdict in this shape:

```
<content>
<explanation>The Generated Answer is correct. ...</explanation>
<is_correct>true</is_correct>
</content>
```

In the recorded run, Claude 3 Haiku generated the answers and Claude 3.5 Sonnet judged them. Claude 3.5 Sonnet graded on substance. An answer passed when it preserved the core of the reference, contradicted nothing in it, and left out nothing critical. Different phrasing, a bulleted layout or additional detail did not count against it.

Two kinds of fault produced a `false` verdict. One was omission, such as naming only one of two items that the reference required. The other was substitution, where the Generated Answer supplied information substantively different from what the reference stated.

Running accuracy is printed while the evaluation proceeds. Halfway through one recorded run, the output read `Processed 50/100 questions. Current Accuracy: 0.6800`, and the progress bar showed roughly 4 to 5 seconds per question. Those figures belong to Claude 3 Haiku and Claude 3.5 Sonnet, so a re-run on current models will give different absolute values.